**Where to set `managedMcpServers` for Claude Code**

`managedMcpServers`, the key that provides remote MCP servers to every Claude Code user while they keep their own, belongs in a managed settings source, meaning a location that the administrator controls. The options are:

- server-managed settings
- a Claude apps gateway policy
- an MDM profile or registry policy
- `managed-settings.json`

Claude Code v2.1.259 or later is required for the key to have any effect.